**No extra setup is needed to stop a Claude batch from Rust**

A program that submitted work to the Claude Message Batches API already holds both things required to call it off: the batch's ID and the handle returned by `client.messages().batches()`. In the Anthropic Rust SDK, that one handle creates batches, retrieves them and reads their results, and cancellation is its `cancel` method.

```rust
let batches = client.messages().batches();
batches.cancel(&batch.id).await?;
```

The `batch` variable here is the value that an earlier `batches.create(requests).await?` returned.